At `https://platform.claude.com/docs/en/manage-claude/usage-cost-api.md`, Claude Platform documents its legacy Usage & Cost Reports. The page explains the `usage_report` and `cost_report` endpoints, which are curl-only and absent from the SDKs. It also lists which platforms offer these endpoints, so a developer can confirm availability there before writing any curl command against them.